A fast-growing software startup is hiring several engineers a month, and its founder is tired of being the bottleneck whenever someone needs access to the company's Claude organization. She wants people in the moment they ask.

On Claude Team and Enterprise plans, the setting she needs is New member approval, under User provisioning in Organization settings > Organization and access. Choosing "Approve automatically" means anyone who asks to join is added without review and placed in the organization's lowest available seat tier.

She should understand the cost side before choosing it. Billing starts the moment a user joins. When the organization has no seats available, billing expands automatically and a new seat is purchased immediately. The alternative mode, "Require admin approval," holds each request until an admin approves it.